Deniz is planning software for a conference with three workshops, each running as its own video session. She hopes a Linux bot in the first workshop can send a "five minutes left" signal that shows up in all three.

The Zoom Video SDK command channel will not carry it that far. The channel, which exchanges custom data between participants, is session-scoped: it works only between participants in the same session. The Zoom plugin's Linux command-channel example in anthropics/knowledge-work-plugins states it directly: "It does NOT span across different sessions."

Even a broadcast with `sendCommand(nullptr, msg)` reaches only the participants of the sender's own session. The channel connects automatically on `joinSession()` and disconnects when the participant leaves, so it belongs to the session that was joined. A signal sent from the first workshop never reaches people in the other two.